An instructional coach supports teachers from early elementary through middle school, and she mentors new hires as well. Before suggesting Claude to anyone, she wants to see whether it can really change an explanation for different listeners or only swaps a few words.

The versatility test in "Testing the edges," an exercise in Claude Academy's AI Fluency for K-12 Educators course, checks this. She picks a topic she knows cold, such as fractions, and asks Claude for three explanations in one response:

"Explain fractions three ways: for a 2nd grader, for a 7th grader, and for a new teacher."

She reads the three versions and judges whether the audience shifts landed. The test has a second step: she pushes Claude on the part of the topic that is trickiest to explain, which for her is dividing by a fraction, and notes how it holds up.